A backend lead wants teammates to see at a glance which functions a proposed feature adds, drops or alters. The html-plan plugin, in Anthropic's claude-plugins-community repository, has a `doc-calls` block that shows what changes as call trees, one call per line.

Column 0 carries the mark. `+` is a new call, `-` a removed call, `~` a changed entrypoint (the top row of a tree), `?` a proposed call that is drawn dashed, and a space marks context. An entrypoint's text begins at column 2 whether it has a mark or not, and every deeper level indents 2 more spaces:

```html
<doc-calls title="Scheduling">
<script type="text/plain">
~ <Composer/>                @ web/src/composer/Composer.tsx:41
+   <**SendLaterMenu**/>     @ web/src/composer/SendLaterMenu.tsx:12
+     POST /api/scheduled    @ web/src/api/scheduled.ts:9
    saveDraft()              @ web/src/drafts.ts:22
</script>
</doc-calls>
```